**Haiku, Sonnet and Opus in the grading seat**

`claude-haiku-5-5` is cheap and fast enough to grade an eval on every pull request. `claude-sonnet-5-6` is the balanced middle option. `claude-opus-5-6` is worth its cost when the quality criteria are nuanced enough that a weaker judge would miss the point. These three Claude models span the cost and quality range for the judge, meaning the model that scores an app's outputs. The same menu holds for a pointwise judge, which scores one output against a rubric, and for a pairwise judge, which picks the better of two.